One insurance broker, two Claude products: the engineering team builds a quote assistant through a Claude Console organization, while office staff use Claude Enterprise on claude.ai. A developer asked to report on both would like to learn a single API rather than two.

The Usage and Cost Analytics API, currently in beta, is available to both products. The credential differs by product:

| Organization | Credential |
| --- | --- |
| Claude Console (Claude Platform) | Admin API key (`sk-ant-admin01-...`) or another Admin API credential |
| Claude Enterprise (claude.ai) | Analytics API key |

So the reporting job calls that API with the Admin API credential for the quote assistant's organization, and with the Analytics API key for the Enterprise organization. The older alternatives each cover one side only: the legacy Usage and Cost API serves Claude Console, and the legacy Claude Enterprise Analytics API cost and usage endpoints serve Claude Enterprise.